**Q: Anthropic Rust SDK: any client-side way to resume a turn that ends early?**

Yes. Version 0.5.0 of the Anthropic SDK for Rust, released on 2026-12-22, added `beta_max_resumes` and `beta_resume_if` to the client, and these two resume a turn that stops early. On the streaming side, the same version made the beta accumulator build `incomplete_content`. That release also introduced API support for resumption, where you send the `resumption-2026-10-08` beta and enable `resumption` to continue a response that stopped at a limit. You need 0.5.0 or later for any of these.